Kenji wants a click on any bar in his usage-by-model chart to open a detailed view for that model, and he has started a lookup table to translate response values into filter values. He can delete it. In the legacy Claude Enterprise endpoint `GET /v1/organizations/analytics/usage_report` (API key with the `read:analytics` scope), the `model` field is a model name in the same form that the `models[]` filter accepts, for example `claude-opus-5-5`.

He groups with `group_by[]=model`, takes the value from the clicked row and sends it back:

```bash
curl -G https://api.anthropic.com/v1/organizations/analytics/usage_report \
    -H "Authorization: Bearer $ANTHROPIC_API_KEY" \
    -d 'starting_at=2026-09-01T00:00:00Z' \
    -d 'models[]=claude-opus-5-5'
```

Rows not attributed to a model, such as code execution, have a null `model`. New integrations should use `GET /v1/organizations/analytics/usage`.